Between adding an AWS KMS key on Claude Platform and attaching it to a workspace sits a test of the key. Its outcome is a short status in the Claude Console: **Connection failed** if something is wrong, **Connected** if the check passes. To run the test on a customer-managed encryption key (CMEK), go to the **Encryption keys** list and click the control next to that key, which is named **Verify**.